**I've never set up a Search campaign on Microsoft Advertising and all I have is a few lines about what I want. Can the PaidSync.ai plugin for Claude turn that into a plan?**

A short brief is the input that the `microsoft-campaign-build` skill starts from. It belongs to the Microsoft Ads Skills by PaidSync.ai plugin, and it plans a complete Search campaign for Microsoft Advertising (Bing Ads). The plan includes the conversion goal, the budget and bid strategy, the locations and location intent, the networks, and ad groups organized by theme. The plugin's listing also says that its skills ask for your approval before making any change.